**`uri` in an MCP App download request**

`uri` sets the name of a file saved through `app.downloadFile`, the method that an MCP App in Claude uses to download files to the user's device. The last path segment becomes the saved file's name, so the value should finish with a name and an extension.

```ts
resource: {
  uri: "file:///report.csv",
  mimeType: "text/csv",
  text: "item,quantity\nmilk,2\n"
}
```

This item is saved as `report.csv`. An item with no `uri` is malformed, and the promise rejects with a message containing `Invalid params for ui/download-file`.